**One developer needs an extra directory**

Oliver's team has agreed on which folders appear in the isolated checkouts that Claude Code creates: `.claude`, `packages/api`, and `packages/shared`. This sprint he alone also works on the web client, and he'd rather not edit the shared file.

The list lives in `worktree.sparsePaths`, which controls the directories written to a new git worktree. Paths that everyone needs are committed in `.claude/settings.json`. Personal paths go in `.claude/settings.local.json`:

```json .claude/settings.local.json
{
  "worktree": {
    "sparsePaths": ["packages/web"]
  }
}
```

Because the lists merge across scopes, Oliver's worktrees now contain the team's three directories plus `packages/web/`. The merge only adds. His local file cannot remove a path from the committed list, so leaving `packages/shared` out of it doesn't drop that directory from his checkouts.